Configurable flags, informal review is a supervision style offered by the cold-start interview in Anthropic's legal-clinic plugin. Certain triggers, such as deadlines, sensitive topics and court filings, cause student output to be marked "CHECK WITH [PROFESSOR] BEFORE SENDING". The style has no formal queue mechanism behind that marking. Responsibility for checking in with the professor rests with the student when a trigger hits.